Why does a freshly created agent session do nothing yet? In Claude Managed Agents (beta), creation is only the first half of the session lifecycle, and work begins when a user event is sent afterward. A developer can follow that create-then-send order with two requests, or fold them into one by attaching the opening events to the create call. The parameter that carries those opening events is `initial_events` (`InitialEvents` in C# and Go, `initialEvents` in Java and PHP).